Response length and session spend are different quantities, and Claude Platform limits them with different controls. A team running Claude Managed Agents that wants a ceiling on the money a single session uses sets a session budget. A ceiling on the length of an individual response comes from `max_tokens`. For a last line of defense standing behind those two caps, the team sets a workspace spend limit.